**What `predefined_agents` makes available**

`predefined_agents` names the predefined agents of a Claude Managed Agents (beta) `multiagent` block. Each one is an agent that was already created, and it works with its own configuration: its model, system prompt, tools, MCP servers, and skills. Placement decides the use. Agents in `subagents.predefined_agents` are ones the session's agent can delegate to, and agents in `workflows.predefined_agents` are ones a workflow (a background program that runs many agents) can use. The `multiagent_20261001` type that holds these settings is not available on Amazon Bedrock.